**Q: If I need several separate Claude analyses, won't I be waiting for each one in turn?**

Not if the analyses are independent and you use a parallelization workflow. In this pattern, a complex task is split into specialized sub-tasks that run in parallel, meaning simultaneously, and a final request aggregates the results. Since the sub-tasks run at the same time, the total time is often less than with a sequential approach, where one analysis follows another. Note the word "often": faster execution is a common benefit rather than a promise for every case. The aggregator request still comes last, once all the individual results have been received.